Priya runs IT for a small consultancy and has inherited a bot that joins Zoom calls and writes down what is said. She wants to change the meeting and credentials without touching the C++ code. The Linux transcription bot guide in the partner-built Zoom plugin (GitHub repository anthropics/knowledge-work-plugins) keeps these settings as environment variables in a .env file. They fall into four groups: Zoom SDK credentials, the meeting to join, the key for the AssemblyAI transcription service, and the bot's own name and retry behavior. Priya edits this file:

```bash
# Zoom SDK Credentials
ZOOM_CLIENT_ID=your_client_id
ZOOM_CLIENT_SECRET=your_client_secret

# Meeting Info
ZOOM_MEETING_NUMBER=1234567890
ZOOM_MEETING_PASSWORD=abc123

# Transcription Service
ASSEMBLYAI_API_KEY=your_api_key

# Bot Config
BOT_NAME="Transcription Bot"
BOT_JOIN_RETRY_ATTEMPTS=5
BOT_JOIN_RETRY_INTERVAL_MS=60000
```

Pointing the bot at another call means changing ZOOM_MEETING_NUMBER and ZOOM_MEETING_PASSWORD.